`type: "inline"` on a thread's `agent` marks an inline agent, one that a dynamic workflow in Claude Managed Agents (beta) defines itself. The object shows the `name`, `description` and `system` that the workflow gave the agent, and its remaining fields describe what the agent runs with. Three fields are absent from it: `id`, `version` and `multiagent`.